Arnab Bose, Asana's Chief Product Officer, explained the aim of the daily digest from At-Risk Renewal, an AI agent that reports to Asana's leaders on renewals at risk. "They could probably have Claude generate a report for themselves," he said in Anthropic's September 29, 2026 article. "But how do we get to the place where there's standardization of the report, there's a shared workspace, and it keeps getting better with every single run?"